**Reviewing our Claude integrations: which ones are exposed to a response being stopped partway?**

We have a live chat widget, a tool-using assistant and an agent dashboard. Where should I look first?

**Answer:** Possibly all three. On Claude Platform, a streaming refusal occurs when a safety classifier stops a response as it streams. It affects code that does any of four things:

1. Displays text to users as it arrives, like your chat widget.
2. Acts on partial output before the response ends, such as an assistant that runs a tool call early.
3. Continues a conversation after a stream stopped early.
4. Follows the events of a Managed Agents session (beta), which covers your dashboard if it's built on that product.

Each of those handlers should check for a refusal when the stream or turn ends.